**Get File Metadata in the Claude API**

Get File Metadata is an endpoint of the Files API, which is part of the Claude API. Its method and path are `GET /v1/files/{file_id}`. Each call concerns exactly one file, the one whose ID appears in the path, and the response describes that file. In the documented example, the description includes the file's name, its MIME type and its size in bytes.